**Q: How do I get honest status lines from my Claude agent? I want "verified" to mean it really saw the evidence.**

Anthropic's "Payments, account numbers, and financial records" system prompt block covers this in three sentences:

```text
Say a check was done only if a tool result in this session showed it before you acted. Otherwise name who told you about it. Say plainly if a required check was skipped or if its result came back only after you acted.
```

The claim needs a tool result, from the current session, that arrived before the action. If Priya only told Claude that she matched an invoice to its order, the status line should credit Priya by name. A required check that was skipped, or whose result came late, gets reported as such. Paste the full block verbatim and test it, because it steers Claude but doesn't enforce the behavior.